A controller reviewing a five-year forecast clicks on a projected revenue cell and finds the plain number 12500 typed in. She asks which cells in a model are allowed to hold typed numbers at all.

The 3-statement-model skill in Anthropic's anthropics/financial-services repository calls its rule "formulas over hardcodes" and marks it non-negotiable. Every projection cell, roll-forward, linkage and subtotal must be an Excel formula and never a pre-computed value. In Python with openpyxl, the difference looks like this:

```python
ws["D15"] = "=D14*(1+Assumptions!$B$5)"   # formula string
ws["D15"] = 12500                          # not allowed
```

Only two kinds of cell may contain hardcoded numbers: historical actuals, and assumption drivers in the Assumptions tab. The controller's projected revenue cell is neither, so under the skill it should be a formula. The skill also tells Claude that if it catches itself computing a value in Python and writing the result, it must stop and write the formula.